**Asking Claude for a short presentation from Python**

A script that should end with a three-slide deck sends one plain-language prompt to the Claude Messages API, plus two arguments that equip Claude Opus 5.6 for the job. One is the code execution tool. The other is `container`, which makes Anthropic's pre-built `pptx` Agent Skill (presentation instructions and files) available. The deck is written inside the container, and `response` carries its file ID.

```python
response = client.messages.create(
    model="claude-opus-5-6",
    max_tokens=16000,
    container={"skills": [{"type": "anthropic", "skill_id": "pptx", "version": "latest"}]},
    tools=[{"type": "code_execution_20260521", "name": "code_execution"}],
    messages=[{"role": "user", "content": "Create a 3-slide presentation on X"}],
)
```